**`completed` with `pass` or `warn`**

These `content_scan` values are the condition for serving a waiting version, that is, a Claude Enterprise plugin version stored but held for its scan. While content scanning is on, nothing else qualifies. A passing result looks like this in the Plugins API:

```json
"content_scan": { "status": "completed", "assessment": "pass", "reason": null }
```

Once the condition is met, the version is normally served without anyone choosing it. Some waiting versions never get served, for example when the scan fails or an upload cancels the wait. Integrations therefore should not poll until `latest_version_id` equals `served_version_id`.